**The Add button on a suggested plugin in Claude Code cloud sessions**

**Add**, the button on a plugin that Claude suggests in a Claude Code cloud session, turns that plugin on for the user's claude.ai account. The effect isn't limited to the session: the plugin stays on after the session ends. Undoing it takes three steps. Open the added plugin from the suggestion card, select **Manage** to reach the plugin's page on claude.ai, and remove the plugin from that page.